`/ip-legal:customize`, the profile-editing skill of the ip-legal plugin in Anthropic's claude-for-legal repository, gives Claude three examples of downstream effects to explain before writing a change. Adding a trademark watch class means `/portfolio` includes the class in watch reports and `/infringement-triage` routes its findings accordingly. Moving enforcement posture from aggressive to middle means `/cease-desist` offers cure-letter drafts as a first option for ambiguous cases instead of going straight to a cease-and-desist (C&D). Adding a ship-blocker open source license means `/oss-review` fails reviews that include that license rather than warning.